Over a year, a hotel concierge bot has collected speed tricks: easy questions go to a different model, the tool list changes once a guest checks in, and a slow request is fired a second time. Now its developer wants to stop re-sending the conversation to the Claude API as well.

That calls for a message thread, where calls after a conversation's first send only new messages, but a thread holds part of the request fixed. It clashes with two groups of levers. One group changes a setting mid-conversation: a model router, a top-level change of effort or thinking, or an edit to `system` or `tools`. The other sends one call twice: a hedged request (a duplicate sent against slowness) or a client retry.

All three of the bot's tricks fall into these groups. Every latency lever in use has to be checked against the thread's field rules and unsupported features.